**Q: No NetSuite connection. What does quote-build do for material prices?**

It has Claude ask you for them. In the Claude for Manufacturing plugin, the quote-build skill normally reads standard cost, actual cost on closed work orders and purchase prices from the ERP, meaning NetSuite or Infor M3. When the ERP is not available, none of those three exist for the run: no standard cost, no actual cost and no purchase-price history. The skill then tells Claude to ask for material prices and rates directly. It also requires the whole cost buildup to be labelled as supplied rather than sourced, which tells anyone reviewing the price that a person provided the figures and that they were not traced to ERP records.